`content_mode` is the Anthropic Python SDK setting that, with the value `"content"`, makes the SDK record content in the OpenTelemetry spans it produces for Claude API calls. The key is nested: it sits inside the `traces` dict, and `traces` sits inside the client's `open_telemetry` option. The example pairs it with a specific tracer provider.

```python
from anthropic import Anthropic
from opentelemetry.sdk.trace import TracerProvider

provider = TracerProvider()
client = Anthropic(
    open_telemetry={"tracer_provider": provider, "traces": {"content_mode": "content"}}
)
```